Batch processing and one-off analysis are job-shaped work: a task is submitted, a result comes back, and no conversation needs to be picked up again. For that kind of work, Anthropic's claude-cookbooks repository runs its Claude Agent SDK research agent in local Docker as "One prompt, one process, then exit," with no server started. The Tier 1 Local Docker setup calls this path ephemeral mode.